# Design note: keys that shape how Claude Code receives managed policy

Most managed settings say what Claude Code may do. A smaller group says how the policy arrives and how it combines with other input. This note covers that group for administrators who deploy Claude Code.

**Placement.** These delivery keys are managed-only. Claude Code ignores them in user and project settings files, exactly as it ignores `allowManagedPermissionRulesOnly` (the limit on which permission rules from developers' settings apply) or `allowManagedHooksOnly` (the restriction on which hooks run, when `true`) in those files. When a key's status is unclear, the Scope column of the settings reference index settles it.

**Combining sources.** `managedSourcesBehavior` chooses between applying one managed source and composing all of them. `parentSettingsBehavior` determines whether parent settings supplied by a host merge under the managed policy.

**Computing policy.** `policyHelper` names an executable that computes managed settings at startup.

**Failing closed.** Server-managed settings are policy delivered from the claude.ai console or a gateway. With `forceRemoteSettingsRefresh` set to `true`, a session that fetches them waits at startup for a fresh fetch and exits when the fetch fails.

```json
{
  "forceRemoteSettingsRefresh": true
}
```

The trade-off is direct: a failed fetch ends the session rather than letting it continue.

**Windows and WSL.** `wslInheritsWindowsSettings` has Claude Code on WSL read the managed settings that you deploy on Windows. The key takes effect when it is set in the HKLM registry or in a file under `C:\Program Files\ClaudeCode`.